**When an exception has a blank message**

Tool code often forwards an exception's message as the tool's output, and that message is sometimes an empty string. On the Claude API, an error result can't be sent that way: it needs non-empty content, and the content has to be text. A loop can substitute a short description, such as "The export job ended without output." The requirement covers both ways of reporting an error in a `tool_result` block, `is_error: true` and its equivalent, `status: "failed"`.